Suspend session deletion (`sessionRetentionHold`), a deprecated setting in Claude Desktop on third-party clouds, stops working on December 17, 2026, without any in-app notice to users. Anthropic's Claude changelog entry of November 3, 2026 says so directly: "Users see no warning in the app." Unless an admin acts before 12 pm PT that day, the idle sessions the setting kept are deleted for good.